A front-end designer named Tomás is choosing icons for a panel that shows an agent's steps, and he needs to know which states a step can be in. A tester also reported a row that stayed on screen long after the agent had dropped that step.

His app uses the Claude Agent SDK on Claude Sonnet 4.6, which has the task-tracking tools by default; models newer than Claude Opus 4.7, Claude Sonnet 4.6 and Claude Haiku 4.5 need an opt-in. With these tools, each todo follows a predictable lifecycle. Claude adds it as `pending` when it identifies a task, sets it to `in_progress` when it starts the work, and marks it completed when the task finishes successfully.

Removal is the case Tomás missed. Claude deletes a todo it no longer needs by setting `status: "deleted"` in a `TaskUpdate` call, and the panel should drop the row when that call arrives.